**The Plugins page banner during a marketplace move**

The **Plugins** page in Claude Desktop on 3P shows a banner with the reason when a device can't fetch a plugin marketplace's new source, or rejects it, during a move made with `expectedName`. While that lasts, the plugins from that marketplace stop loading on the device. They load again once the device fetches the new source. One exception applies: users may have to reinstall a plugin that was installed by a Claude Desktop version before 1.44121.0.